**Finding a session that was archived after you reconnected**

After a failed connection you ran `/remote-control` in Claude Code, and the session you had been following from your phone or browser is now archived. Look among your archived sessions at claude.ai/code, where it remains available. Claude Code archives the earlier server session on reconnect when the conversation changed during the outage, either because compaction rewrote it or because you moved to another conversation with `/resume`. This is how Remote Control handles reconnection in those two cases.